**Q: In Anthropic's Small Business plugin I have my own connector for a product, plus the plugin's `small-business:` entry for it. I assume those are treated as one connector? And where do skills learn non-obvious parameters?**

Your assumption is correct. The owner's own connector and the plugin's manifest registration of the same product, named `small-business:<name>`, count as a single connector. A gate, meaning a skill's connector requirement, opens if either of the two is authorized.

For parameters, the plugin has a shared file, `connector-call-shapes.md`. It collects the parameter shapes that connectors require but that tool descriptions do not make obvious. A skill reads the row for a connector before making its first call to that connector.